# Reference Card: Where Schemas Stop Server-Side Fallback

Server-side fallback (beta, header `server-side-fallback-2026-07-01`) retries a refused Claude API request on another model. Requests that use structured outputs or strict tool use carry a schema, and they can end in a refusal with no further attempt.

## When the requested or a fallback model is later than Claude 5.5

| Situation | Streaming | Non-streaming |
| --- | --- | --- |
| The refusal follows output that didn't match the schema | Applies | Applies |
| The fallback model can't have the schema enforced | Applies | Applies |
| The refusal cuts off a strict tool call | Applies | Doesn't apply |
| Text was already delivered and the request has a JSON output format | Applies | Doesn't apply |

**Mismatched output.** A fallback credit token is what a refusal can carry for your own retry. After a mismatched tool call there is none. After mismatched JSON output, redeeming it can produce a 400 error. Resend without the token if no server tool ran. Otherwise pass the error to your caller, because retrying would run the tool and bill it a second time.

**Unenforceable schema.** The requested model accepts it, but it might contain a keyword outside JSON Schema or exceed the fallback model's schema limits, which are tighter on Claude 5.5 and earlier. The API gives no up-front rejection.

## When the requested model is Claude 5.5 or earlier

* `fallbacks: "default"` passes over models later than Claude 5.5, so the refusal can stand.
* A later model is tried only when `fallbacks` lists it. It applies its own rules and in rare cases stops with `schema_enforcement_failed`.
* Listing a later model alongside a strict server tool other than code execution returns a 400 error.